# Worked example: turning content blocks into log lines with the Python Agent SDK

A content block is one typed piece of message content. The Python Agent SDK gathers all of them in the union type `ContentBlock`, which has six members: `TextBlock`, `ThinkingBlock`, `ToolUseBlock`, `ToolResultBlock`, `ServerToolUseBlock` and `ServerToolResultBlock`. The goal here is a function that renders one block as one line of a log.

```python
def to_line(block):
    if isinstance(block, TextBlock):
        return f"text: {block.text}"
    if isinstance(block, ThinkingBlock):
        return f"thinking: {block.thinking}"
    if isinstance(block, ToolUseBlock):
        return f"call {block.id}: {block.name} {block.input}"
    if isinstance(block, ToolResultBlock):
        label = "error" if block.is_error else "result"
        return f"{label} {block.tool_use_id}: {block.content}"
    return f"other: {type(block).__name__}"
```

Imports are omitted. Each branch follows the shape of its dataclass.

A `TextBlock` has one string field, `text`, so `TextBlock(text="Done")` yields `text: Done`.

The `ThinkingBlock` applies to models with thinking capability. It holds two strings, `thinking` and `signature`, and the log prints only the first.

For a tool request, `ToolUseBlock` supplies `id` and `name` as strings and `input` as a `dict[str, Any]`.

Tool execution results need the most care. On `ToolResultBlock`, only `tool_use_id` is required. `content` may be a string, a list of dicts or `None`, and `is_error` may be a boolean or `None`; both default to `None`. The truthiness test labels a block as an error only when `is_error` is `True`.

The final line catches `ServerToolUseBlock` and `ServerToolResultBlock`, so those two union members still show up in the log under their class names.